An invoicing tool lets each customer pay for Claude API usage through the customer's own Claude organization, which is its account with Anthropic. One customer approves the link, and the tool reports that a link already exists.

In the Claude Platform OAuth beta, this is the error `user_profile_already_linked`. On the app's redirect URI it has two possible causes. Either the customer's organization is already linked to the app through a different user profile (a `uprof_` ID), or the user profile in the request is already linked to the app through a different organization.

The invoicing tool should also handle it at `https://auth.claude.com/v1/oauth/token`. The token endpoint returns the same error, in a JSON body, when the profile or organization was linked another way between the approval and the code exchange. A clean redirect therefore doesn't rule it out.